**Q: Employee is 52. Anything special about the release?**

Yes. The `termination-review` skill in the employment-legal plugin (Anthropic's claude-for-legal repository) explains that when an employee is 40 or over, a federal law, OWBPA, imposes specific requirements on the release. Those requirements affect the consideration period, the revocation period and the required advisements. For group terminations, they also include required decisional-unit disclosures.

The skill collects the relevant facts early. Its first step asks for the employee's age and whether other employees are being terminated as part of the same decisional unit or program. Claude then researches the rule that governs the specific situation and cites primary sources. The result is a draft for attorney review.